# Worked example: two label rules in one `access_policies` value

An admin setting up the Claude for Office add-in with the claude-for-msft-365-install plugin wants two rules based on Microsoft Purview sensitivity labels. The add-in should not run on documents labeled "Highly Confidential", and files labeled "Confidential - Restricted" should not be attachable. Both go into `access_policies`, the add-in's list of allow and deny statements.

The first rule is what the plugin's access-policies command calls the common ask. It is a `deny` on the action `addin.access` with a resource of type `open_file`, meaning the document that is currently open.

The second rule denies `file.upload` on a resource of type `uploaded_file`. Here the label being checked is the attached file's own, and the control covers Office files and PDFs.

The value is a single JSON array holding both statements:

```json
[
  {
    "effect": "deny",
    "action": "addin.access",
    "resource": {
      "type": "open_file",
      "identifiers": [{ "type": "mip_label_guid", "equals": "<guid>" }],
      "description": "Highly Confidential"
    }
  },
  {
    "effect": "deny",
    "action": "file.upload",
    "resource": {
      "type": "uploaded_file",
      "identifiers": [{ "type": "mip_label_guid", "equals": "<guid>" }],
      "description": "Confidential - Restricted"
    }
  }
]
```

Each `<guid>` is replaced with the GUID of the corresponding label. Matching uses `mip_label_guid` since GUIDs survive label renames and do not change between locales. The readable label name sits in the optional `description`.

When one effect should cover several actions, `action` accepts an array, as in `{ "effect": "deny", "action": ["file.upload", "skills.authoring"] }`. Once the JSON is complete, the admin hands it to the plugin's manifest command as one more key.